**Q: `/undo` vs `/rewind`, `/proactive` vs `/loop` in Claude Code. Different commands?**

No, each pair is one command with two names. An alias is a second name that runs the same command, and Claude Code gained these two on consecutive days:

- `/undo` became an alias for `/rewind` in Claude Code 2.1.108, released April 14, 2026.
- `/proactive` became an alias for `/loop` in Claude Code 2.1.105, released April 13, 2026.

After those changes, typing `/undo` ran `/rewind`, and typing `/proactive` ran `/loop`. Because the two aliases arrived in different releases, 2.1.105 had the `/proactive` alias but not yet the `/undo` one.